**I'm new to making designs inside Claude. What format do they get saved as, and what do my old Claude Design projects turn into?**

Everything ends up as an artifact. Any new design, design system, or slide deck that you start in Claude is created as an artifact, and a project from standalone Claude Design (claude.ai/design) becomes an artifact at the moment you move it to Claude. Until you move an older project, it remains in the standalone version, which closes on December 14, 2026. On Team and Enterprise plans, artifacts must be turned on for your organization before a project can move.